**How a model recognizes a state handle in MCP**

Names and tool descriptions are what a client or model has to go on when working out that one Model Context Protocol (MCP) tool's result belongs in another tool's arguments. Seeing `basket_id` come out of `create_basket` and go into `add_item`, it must infer that the value is a state handle, meaning an identifier for state kept across calls. No marker or declaration says so. This is an acknowledged consequence of SEP-2567, created on 2026-03-11, which adds no handle concept to the protocol.